**Design note: separating write actions in an internal skill admin panel**

Our panel will manage custom skills for agents on Claude Platform through the Skills API. That API offers eight operations, all under the base path `/v1/skills`. Four apply to skills themselves (create, list, get, delete), and the same four apply to a skill's versions. This note covers two design choices: where the "new skill" action lives, and how deletion is presented.

*Creating a skill.* Create Skill is `POST /v1/skills`. The path contains no `{id}`, so the action does not depend on a selected skill. The "New skill" button therefore belongs on the top-level screen.

*Deleting.* The API has two distinct delete operations, and the panel gives each one its own control:

| Control label | Operation | Request |
|---|---|---|
| Delete skill | Delete Skill | `DELETE /v1/skills/{id}` |
| Delete this version | Delete Version | `DELETE /v1/skills/{id}/versions/{version}` |

The two requests share a method and a prefix, and they differ only in the trailing `/versions/{version}` segments. Code that builds both from one template with an optional suffix could target the whole skill when a user meant to remove one version. We will write two functions instead. The version function requires both the skill ID and the version, and it refuses to send anything when either is missing.

*Placement.* "Delete this version" appears on each version row. "Delete skill" appears once, on the skill's own screen, and its confirmation text names the skill.